**Where a locally installable MCP server package is described**

A developer who wants to describe a Model Context Protocol (MCP) server that ships as a locally installable package, along with its runtime configuration, should use the MCP Registry's `server.json` format, whose schema is owned by the Registry. An MCP Server Card is the wrong format for this job. Under SEP-2127, the Final Extensions Track proposal created on 2026-01-21, Server Cards are limited to remote connectivity, so the extension leaves out package-installation types and does not add a `Server` superset.